A Claude Enterprise admin may notice that the default effort level for new conversations dropped without being edited directly, or that a higher level can't be used as the default. Both follow from the organization's effort cap for the default model. The default may never exceed that ceiling, so reducing the ceiling beneath the existing default effort brings the default down to the same level.